After a `pause_turn` stop, the standard move on a Claude API message thread (beta) is a continue request with `"messages": []`. One condition brings a different procedure into play, and it affects `max_tokens` and `server_timeout` stops too. That condition is a request that enables Resumable Messages, which are in beta and come with their own steps for threads.